Keeping a tool such as `query_database` available only to Claude's code conflicts with naming it in `tool_choice`, so one of the two has to give. In the Claude API's programmatic tool calling (code execution version `code_execution_20260120` or later), a developer who wants the code-only setup takes the tool out of `tool_choice` and lets Claude call it from its code. A developer who wants to keep the tool in `tool_choice` adds `"direct"` to its `allowed_callers` list. Both changes address the HTTP 400 `invalid_request_error` on `tool_choice`.